After upgrading, a platform developer who wrote request-filtering code for his sandbox wants to know which behaviours he should retest now that HTTPS decryption works differently.

In Anthropic Sandbox Runtime (srt), `tlsTerminate` no longer uses a per-tunnel listener, and on a supported runtime (Node, or Bun 1.4 or later) several changes are visible. The server name passed to `filterRequest` as `sni` is now lower-cased. An upload is cut once it has not moved for 300 to 360 s, no longer 300 s after it began, so a long upload that keeps moving is not cut by that timer. Under Bun, an HTTP/1.1 request without a `Host` header inside a tunnel is answered `400`, as Node's parser already does.